Confirming an edit to a Claude Tag Bundle's instructions fails in two places. A session that was already running holds on to the text it began with, and the settings of a Slack channel or workspace omit Bundle instructions entirely, including when you read what applies in a channel. The text itself belongs to the Bundle object, `beta_claude_tag_bundle`, in the beta Claude Tag API, which only Claude Enterprise organizations can use.